# Reading the Organization's ID and name in Terraform

To get the ID or the name of an Anthropic Organization inside a Terraform configuration, use Anthropic's Terraform provider, which `terraform init` installs from the Terraform Registry when the configuration contains this line:

```hcl
source = "anthropics/anthropic"
```

The Organization's identifier is exposed as `id` and its name as `name`. Each value is a String that can only be read. The data source that holds this pair is `anthropic_organization`. Because the provider is still pre-release software in public beta, later breaking changes may mean that configurations need updating.